Managed Agents, where Claude's thinking (reasoning ahead of an answer) is always on, has thinking listed as available for all models on three platforms: the Claude API, Claude Platform on AWS and Claude Models on Google Cloud (Anthropic managed). Four other platforms list only the Messages API for thinking. Those are Amazon Bedrock, Amazon Bedrock (bedrock-runtime), Claude Models on Google Cloud (Google managed) and Microsoft Foundry.